An introspection client is a second Keycloak client, needed only if the MCP server introspects tokens from a realm that accepts workload authorization grants from self-hosted Claude Managed Agents. It has **Client authentication** on and **Standard Token Exchange** off. Once it exists, each client scope created for the MCP server's scopes gets a second **Audience** mapper with this client in **Included Client Audience**.